**Our deploy tool runs for 20 minutes through async tools on the Claude Messages API. How do we keep an overload from ending it once `max_retries` is used up?**

Add a retry layer of your own. Catch overload errors and connection errors, and send the request again while tool calls are running. Put a delay between attempts and a limit on them.

Wrapping the SDK in a retry loop is normally advised against, and this case is a deliberate exception because it keeps the running work alive. In the sample Python async tool loop, a request that fails after its 10 SDK retries ends the loop, and the `finally` block then stops the running calls. Those retries usually last under a minute, far shorter than your deploy.